**`TracksToolInput` and `src/_vendor/<name>/README.md` in anthropic-sdk-typescript**

`TracksToolInput` is an example of a hand-written union in anthropics/anthropic-sdk-typescript that shadows a generated one. Unions of this kind have to be updated when the spec adds a member. The repository's CLAUDE.md also has a rule for vendored code, which asks contributors to say where the code came from and what changed locally in this file:

```
src/_vendor/<name>/README.md
```